Claude Duet, available as a research preview, is a proactive agent that a person messages the way they would message a trusted coworker. Messages can be typed or spoken, and they go into one ongoing thread, so a quick reply and a weeklong project begin in the same place. The work that Claude Duet accepts ranges from a quick request to a bigger task to ongoing work that it keeps moving while the person is away.